**Q: Is it true that an agency checked Claude's Supermetrics output for weeks and found no hallucinations?**

Yes, that is what Anthropic's Supermetrics case study reports for one agency. Morten Kleven, a digital marketing strategist at the Norwegian agency Layer, spent weeks validating Claude's output on live marketing data before rolling the Supermetrics integration out to clients. Kleven's verdict was: "I have not found a single hallucination or incorrect data point." Kleven also said that trust is everything when AI is used for client reporting. The zero-hallucination result is the finding from Layer's own multi-week validation.